Check 3a of the `modernize-preflight` command in the code-modernization plugin for Claude Code tells Claude to read the existing build definition first. That means the CI or pipeline definition (`azure-pipelines.yml`, `Jenkinsfile`, `.github/workflows/`, `.gitlab-ci.yml`, build JCL procs, a `Makefile`) and the build configuration above or beside the code (`Directory.Build.props`, `nuget.config`, a parent POM, `settings.xml`, `.mvn/`, a private-registry `.npmrc` or `pip.conf`). The command calls this the most honest record of the pinned toolchain, where dependencies really come from and what a naive build skips. Claude quotes the pinned version and dependency source and flags anything bespoke.